The technical co-founder of a small coaching startup wants her product to receive live audio and transcripts from customers' meetings and online seminars, but she has never registered anything with Zoom and does not know where to click. What she needs is an app for Zoom Realtime Media Streams (RTMS). The `zoom-rtms` skill in the partner-built Zoom plugin gives this route for meetings and webinars:

1. Go to marketplace.zoom.us -> Develop -> Build App.
2. Choose **General App** -> **User-Managed**.
3. Under Features -> Access, turn on **Enable Event Subscription**.
4. Under Add Events, search "rtms" and select the events, such as `meeting.rtms_started`.
5. Under Scopes -> Add Scopes, search "rtms" and add the scopes, such as `meeting:read:meeting_audio`.

Event subscription matters because an RTMS backend waits for a start webhook event before it handles a stream. Video SDK sessions use a separate Video SDK App instead.